Agents built with Claude are more challenging to instrument, test, and evaluate than workflows. The cause lies in how an agent operates: Claude forms its own plan for using a set of tools, so the developer often doesn't know what series of steps will be executed. A workflow, being a predefined series of Claude calls, has steps that are known exactly.